**Long Managed Agents session, need to find one tool call and export it. Fastest way?**

Use the transcript in the Console session viewer for Claude Managed Agents (sidebar, **Managed Agents**, **Sessions**; Developers and Admins only). The transcript is organized by model request and shows thinking, tool calls with their inputs and results, and streaming text.

Type the tool's name into the **Filter events** box. That box also matches on ID, type or text, and pressing Enter moves you from one match to the next. You can then copy the transcript or download it as JSON. While a filter is active the export is filtered too, so clear the box first whenever you want everything.